Export in Claude Docs works in two steps: the user clicks Export, then picks a format. The formats on offer are Word, PDF, Markdown, HTML, plain text, and Google Docs. Since Anthropic's December 2, 2026 update, these steps are also open to people a doc has been shared with, for most shared docs and at any access level.